A cloud admin asked to connect an AWS account, Google Cloud project, or Azure subscription to an Anthropic organization may want to know what Anthropic receives. The answer is read access. It isn't the same on every cloud, and it can be removed afterward. Handing it over is called granting verification access, the second of three steps for creating a linked cloud account: identify the account, grant verification access, and verify. Only someone who administers the account can run the setup in the cloud.